**Q: Taking over a Linux host that runs our Claude Enterprise MCP tunnel under Docker Compose. The previous owner left no notes. How do I work out what's deployed?**

**A:** Go to the deployment directory and open its `.env` file. The image digests in that file identify the release. Compare them with the digests published for each release, and the match is yours.

For instance, release 3.0.0 of December 15, 2026 published these digests:

```text
tunnel-gateway v1.0.0
sha256:c146ff0fe686494319ef97252d598165e0ae04f75ab0be15b1639bb4db176593

tunnel-client v0.4.9
sha256:c2c8d7e0b49f5cd892d76e9912d87a7c543d929425637d7d2fa7a57d1444f94b
```

If your `.env` file holds those two values, the host is on release 3.0.0. The `helm list -n mcp-tunnel` command is for installs made with `helm`, so it isn't the method for this host.